**Directing how tools are used**

A request to the Claude beta Messages API can direct tool use in four ways. It can call for a specific tool (`BetaToolChoiceTool`), call for any of the available tools (`BetaToolChoiceAny`), leave the decision to the model (`BetaToolChoiceAuto`), or rule out tool use altogether (`BetaToolChoiceNone`). These options govern the tools that the request provides, and together they form the union type named `BetaToolChoice`.